A video production agency's asset library exposes a Model Context Protocol (MCP) server. An editor-turned-developer wants a Claude-powered assistant to find clips in it, and he is about to rewrite each library operation as a separate function definition.

Claude Platform provides the MCP connector for this case: it is the feature for connecting Claude to MCP servers. Since the library already has such a server, he can connect through the MCP connector.

A second route exists if he prefers to write the connecting software himself. The Model Context Protocol project publishes a guide to building an MCP client at https://modelcontextprotocol.io/docs/develop/build-client. His choice is therefore between using Claude Platform's MCP connector to reach the asset library's server and building his own MCP client by following that guide.